**Reporting on the default workspace without subtraction**

To learn what its uncategorized Claude traffic costs, a bike-rental app takes the organization's total and subtracts every named workspace. The arithmetic breaks whenever someone adds a workspace and forgets to update the list.

The beta Usage and Cost Analytics API makes this unnecessary for Claude Console organizations. The default workspace has its own `wrkspc_` ID, like every other workspace. When results are grouped by `workspace_id`, its rows carry that ID. The ID also works as a filter on `/v1/organizations/analytics/cost` and `/v1/organizations/analytics/usage`:

```
workspace_ids[]=wrkspc_...
```

This differs from the legacy Usage and Cost API, which reports `workspace_id: null` for the default workspace. To find the ID, call List Workspaces with `include_default=true`. Claude Enterprise organizations are a separate case: the Usage and Cost Analytics API returns `null` for their `workspace_id`.